Messages API requests on the first-party Claude API got a higher size ceiling on October 28, 2026, when Anthropic raised the maximum request size from 32 MB to 128 MB. The Token Counting API received the same increase, so both APIs moved to a limit four times the old one. The announcement named these two APIs and the first-party Claude API as the scope of the change.